One hundred test tickets are enough to state two example targets for a router built with Claude. The first says that 95 percent of them should get the right intent. The second compares spending with whatever method routes tickets today and asks for a 50 percent reduction on average over those tests. Offered as examples rather than fixed requirements, these targets are the sample thresholds for accuracy and for cost per classification.